Chen copied a command-checking shell script into his project on a new MacBook and pointed his Claude Code settings at it, but he skipped the setup on the machine itself. He wants to know what else is needed before it works.

The script is a Claude Code command hook, a shell command run automatically at a lifecycle event such as `PreToolUse`. On macOS and Linux it has two prerequisites. First, the file has to be executable or Claude Code can't run it. From a shell in the project directory, Chen runs:

```bash
chmod +x .claude/hooks/block-rm.sh
```

Second, this script, like the other Bash hook examples that parse JSON input, relies on `jq`. Chen must install `jq` and confirm that it is on his `PATH` before trying the hook.